Once a Claude Code agent proxy credential is gone, its secret material has been removed, no host can be sent it any more, and the credential row no longer exists. The Compliance API feed (`GET /v1/compliance/activities`) keeps the link to the owning agent proxy profile by recording `profile_id` (for example "capp_01HX...") beside `credential_id`, which lets an auditor match the removal with other audit events for the same profile. The activity type for this event is `ccr_agent_proxy_credential_deleted`.